**Q: How much can I stuff into one Claude Mythos 5.2 request, how much can come back, and can I raise either ceiling?**

Claude Mythos 5.2 has a 1M token context window and a max output of 128k tokens. Claude Fable 5.2 has identical limits, so one sizing plan works for both `claude-mythos-5-2` and `claude-fable-5-2`.

The 1M figure is the default and the maximum at once. You get the full window without stepping up from a smaller default, and no larger size sits above it. Keep the two numbers separate when you plan: 1M tokens describes the context window, while 128k tokens is the most that either model outputs. A large window doesn't mean a reply of the same length.